A path that a repository's settings re-open for reading may still be unreadable in the Claude Code sandbox. While `permissions.blockReadsOutsideWorkingDirectories` covers sandboxed commands, the repository's entries are excluded. With `allowManagedReadPathsOnly` set, entries from different settings files aren't combined at all. The default for `sandbox.filesystem.allowRead` is otherwise to merge entries from the settings files loaded for the session.